Futures markets for AI agents and insurance products for cognitive assets were possibilities imagined by ChatAndBuild CEO Christel Buchanan in Anthropic's case study on her company. She raised them alongside her view that linguistic diversity was turning into a competitive advantage against English dominance in AI. ChatAndBuild, she said, was creating financial instruments tied to how agents perform, and her name for them was "cognitive derivatives."